**Viewing `iss`, `aud` and `sub` from a terminal**

Comparing a rejected token against your issuer and rule settings requires seeing its claims in readable form. For a Workload Identity Federation exchange on Claude Platform, take the exact JWT that was submitted, store it in `JWT`, and decode its middle, dot-separated segment from base64 into JSON. The following `jq` command does that:

```bash
jq -rR 'split(".")[1] | gsub("-";"+") | gsub("_";"/") | @base64d | fromjson' <<< "$JWT"
```